Dana maintains a help-desk tool and has been asked to connect it to her company's Zoom phone system. Before designing anything, she wants one list of every phone-related call the API offers, and she wants to know whether that list tracks Zoom's own documentation.

The Zoom plugin, a partner-built Claude plugin in the anthropics/knowledge-work-plugins GitHub repository, carries such a list in its rest-api skill at `skills/rest-api/references/phone.md`. The file describes itself as the "Authoritative endpoint inventory for Phone" and says it mirrors the official Zoom API Hub OpenAPI document for that product area. Dana can open it to see each operation's HTTP method, path, summary and operation ID, grouped by tag, such as `GET /phone/account_settings` with the ID `listZoomPhoneAccountSettings`.